**Tracking Claude Code spend and token use**

How much was spent on Claude Code in total, what each session cost, and how cost divides by model are three questions answered by cost metrics: total spend, cost per session and cost by model. Input/output tokens and cache efficiency form a separate group, token usage. Both groups are tracked in the Claude Code ROI Measurement Guide, the return-on-investment walkthrough in the GitHub repository anthropics/claude-code-monitoring-guide.